**Q: Before any discounting happens, which numbers does the initiating-coverage valuation task pull out of the financial model?**

A: Step 1 of Task 3 (Valuation Analysis), in the initiating-coverage skill of Anthropic's anthropics/financial-services repository, extracts data from the Task 2 financial model. It takes five years of projections, 2025E-2029E: revenue, EBITDA, EBIT, the tax rate, D&A (depreciation and amortization), CapEx (capital expenditure) and the change in NWC (net working capital). From the current balance sheet it takes total debt, cash and equivalents, net debt (debt minus cash) and diluted shares outstanding. Scenario data is extracted too: the revenue CAGR (compound annual growth rate) and terminal margin for each of the bull, base and bear cases. The same step also pulls unlevered free cash flow.